A crop-advisory app for small farms reaches Claude through Claude Models on Google Cloud (Anthropic managed). Its developer wants to script one isolated area per growing region, and she is hunting for an Anthropic admin key because a colleague at another company used one.

The areas are workspaces, and the Admin API is the tool for creating, listing and archiving them. Her colleague's credential doesn't carry over, though. A Console Admin API key, an access token with the `org:admin` scope, or a personal or service account key scoped to the organization is how callers authenticate outside these cloud platforms.

On Claude Models on Google Cloud (Anthropic managed), Admin API workspace management uses that platform's base URL and credentials instead. Claude Platform on AWS follows the same rule with its own base URL and credentials. Her script should therefore target the Google Cloud platform's base URL with its credentials.